Asking only for "a launch brief" leaves Claude without a purpose, an audience, or a scope. Compare "A two-page launch brief for our sales team covering pricing, timing, and the top three customer questions," which tells Claude who the readers are and which topics belong in it. If the material sits in a particular file or connected app, pointing Claude to it by name helps as well. Spelling out purpose, readers, and coverage is the recommended way to request a doc in Claude Docs.